Whether the shipped base policy and demo ceiling of the openshell-policy quickstart are checked by the real `openshell-prover` depends on the machine. The check happens when the prover is on `PATH`, a condition that CI meets, and it is carried out by `test_real_prover.py`. Otherwise the tests in this part of Anthropic's claude-quickstarts repository rely on a stand-in prover, and they execute the actual `../openshell/on-work.sh` script with a stub standing in for `openshell`.